Messages API support for the SDK tool runner spans seven platforms: the Claude API, Claude Platform on AWS, Amazon Bedrock, Amazon Bedrock (bedrock-runtime), Claude Models on Google Cloud (Anthropic managed), Claude Models on Google Cloud (Google managed) and Microsoft Foundry. On each of them the status is beta and all models are covered. The tool runner is the SDK helper that runs tools when Claude calls them, handles the request/response cycle, manages conversation state, and provides type safety and validation.